`CodeExecutionTool20250825::with()` illustrates how v1 of the Claude API PHP SDK, which uses API version `2026-10-21`, treats enum arguments. Like every `with()` method and setters such as `withAllowedCallers()`, it still accepts an enum case or that case's value, so existing calls need no edits. The difference appears when you read the property. Version 1 stores the case's value, matching what the property types already declare. Earlier versions stored a case just as it was passed.

```php
$tool = CodeExecutionTool20250825::with(allowedCallers: [AllowedCaller::DIRECT]);
// v1: $tool->allowedCallers contains AllowedCaller::DIRECT->value
```